Anthropic's External Researcher Access Program, which offers free API credits for high-priority AI safety and alignment research, evaluates submissions on the first Monday of each month. The monthly schedule helps Anthropic manage the program sustainably and give fair consideration to all applicants. If that timing is a significant obstacle for a research timeline, the applicant is welcome to purchase API credits in the interim and begin work immediately.